**Code review: calling Claude from front-end code with the TypeScript SDK**

The change under review adds a chat box to a public web app. It places an API key in the page's code and sets this option in the Claude TypeScript SDK:

```ts
dangerouslyAllowBrowser: true
```

**Comment 1: what the option does.** A request that goes straight from a browser to the Claude API is a cross-origin (CORS) request. The API accepts one only if it includes the header `anthropic-dangerous-direct-browser-access: true`, and the TypeScript SDK sends that header when `dangerouslyAllowBrowser` is `true`.

**Comment 2: the key is exposed.** Anyone who uses this webpage can read a credential in its code. Please move the Claude API call to our back end. The front end should call the back end, and the back end should hold the credential and call Claude.

**Comment 3: the option doesn't guarantee access.** Certain organization and workspace settings block browser requests even when the header is present. Legacy zero data retention (Legacy ZDR) and HIPAA readiness are two of them. Where such a setting applies, nothing in the Claude Console overrides the block.

**Comment 4: a note for the rewrite.** Please don't build the back-end route as a pass-through that forwards the incoming request as it is. A forwarded request keeps the browser's `Origin` header, which makes the Claude API treat it as a browser request again. The route should construct a new request to the Claude API.

**Verdict:** changes requested.